**Worked Example: Overriding Two MCP Tools with the Anthropic Terraform Provider**

Suppose a Claude Managed Agents agent, defined with the `anthropic_beta_agent` resource of the Anthropic Terraform provider (public beta), connects to an MCP server named `docs`. The team wants the server's `search` tool to use the `always_allow` policy, wants its `delete_page` tool switched off, and wants every other tool left on the default. The server and tool names are illustrative. This `tools` attribute expresses that setup:

```terraform
tools = [{
  mcp_toolset = {
    mcp_server_name = "docs"
    configs = [
      {
        name              = "search"
        permission_policy = { always_allow = {} }
      },
      {
        name    = "delete_page"
        enabled = false
      }
    ]
  }
}]
```

The value `"docs"` works only if the agent's `mcp_servers` array contains a server with that name, because `mcp_server_name` has to match one. The string can be 1-255 characters long.

No `default_config` appears in the entry, so the server-wide permission policy falls back to its default. For an MCP toolset, `default_config.permission_policy` defaults to `always_ask`, and that policy applies to any tool from `docs` without its own override.

Both `configs` entries supply `name`, the only required attribute, which accepts 1-128 characters. The first adds `permission_policy` and the second adds the Boolean `enabled`. Both of these are optional, and each takes precedence over `default_config` for the named tool.

The policy object offers three optional attributes: `always_allow`, `always_ask` and `auto`. The same three are available per tool in `configs` and server-wide in `default_config`. The schema gives none of them any nested fields, which is why `always_allow` is set to an empty object, `{}`.